**Getting a custom Agent SDK tool to run in parallel**

A tool that you define yourself in the Claude Agent SDK executes sequentially unless you say otherwise, even when Claude requests multiple calls in one turn. To allow it to run in parallel, go to the tool's annotations and set `readOnlyHint`. Python code keeps that camelCase name too, since both the Python and TypeScript SDKs take the field from the MCP SDK.